Skill evals, the tests that Anthropic's skill-creator helps authors write, have two uses that Anthropic singles out as important. The first is catching regressions in quality. As models and the infrastructure around them evolve, an Agent Skill that worked well last month might behave differently today. Running the evals against a new model gives an early signal that something has shifted, before the change affects a team's work.